Lumen is a plugin made by Ory Corp and listed in the Claude plugin marketplace. Its listing describes it as "Precise local semantic code search via MCP." The search is semantic, it covers code, it runs locally, and Claude reaches it through an MCP server that the plugin provides.